`PlainTextSource` supplies the text of a plain text document in the Anthropic C# SDK, and the text is passed to its constructor. It serves as the `Source` of a `DocumentBlockParam`, which can also set a `Title` and enable `Citations` so that Claude's response can reference the text. The document block belongs in the same `List<ContentBlockParam>` as the `TextBlockParam` that asks the question.

```csharp
new DocumentBlockParam
{
    Source = new PlainTextSource("The grass is green. The sky is blue."),
    Title = "My Document",
    Citations = new CitationsConfigParam { Enabled = true },
}
```